Every few months Hana, a wedding photographer, changes the passwords on the sites she uses for print orders and bookings. She is wary of any new tool that needs its own list of credentials, since she would then have two places to update and one would drift out of date.

The 1Password connector for Claude Duet uses the logins she has already saved. A password is added, updated or edited once, in 1Password, and there is no additional copy to maintain in Claude Duet. When Hana changes her print lab password, she records it in 1Password as usual and has nothing further to edit on the Claude Duet side. The same goes for a new account: she saves it in 1Password, which is where Claude Duet requests logins from when a task reaches a sign-in page.